The Code with Claude session on building agents in Microsoft Foundry is a hands-on workshop, and its description lays out three steps for attendees. They provision Claude in Microsoft Foundry, connect it to a real MCP (Model Context Protocol) server with Claude Code, and build a working agent. According to the session's listing on claude.com, participants leave with "running code and a cupcake to prove it."